Claude Platform on AWS supports the prebuilt self-hosted workers of Claude Managed Agents, which claim sessions from a queue and run their tool calls on hosts you operate. Its listed availability matches that of the Claude API on both counts: the Managed Agents API has beta status, and it covers all models. The required beta header is `managed-agents-2026-04-01`.